**Token server and API server are on different domains. Which belongs in the host list of a Claude Tag JWT credential?**

List the hosts that Claude calls. In the Claude Tag API (beta, Claude Enterprise organizations only), an `oauth2_jwt_bearer` credential's `allowed_hosts` names the hosts that receive the credential. The host of `token_endpoint` can be left off, since the token request comes from Claude Tag and not from Claude.

Check the token response for an `instance_url` field, though. Salesforce returns one, and when it's present, the access token is sent only to the host in that URL. That host has to appear in `allowed_hosts`. If it's missing, no request gets the token, whatever other hosts you listed.